**One of our Owners got phished on claude.ai. Does that touch our MCP tunnel?** They never handled the tunnel servers or keys.

It does. In Claude Enterprise, an Owner or Primary Owner can create both the connect token and the setup token, so their claude.ai session alone is enough to impersonate your proxy. With both tokens, an attacker can add their own certificate authority (CA), run a proxy that Anthropic trusts, and read requests, including OAuth tokens. A compromised Anthropic content delivery network (CDN) could get there too, by stealing an Owner's session or both tokens in transit, and the TLS session doesn't stop it from adding a CA and receiving your requests. An exposed Owner account calls for the compromise response.